**Q: I assumed the "Claude Tag has been turned off for your Claude organization" message was only about channels and the workspace's organization. Why do I get it in my DM with Claude too?**

Claude Tag sends that reply on every surface in Slack: channel mentions, DMs, and `@Claude connect`. What changes is the organization it refers to. In a channel mention, the parenthetical points to the Claude organization that the Slack workspace is connected to. In a DM, it names the organization that your connected claude.ai account belongs to, because that organization's setting is the one that failed the check. Read the parenthetical first, since the **Enable Claude Tag in Slack** switch that matters is the one in the organization it points to.